**Is there a cheat sheet of every option `ant apply` takes? I keep guessing.**

`ant apply`, the `ant` CLI command that creates and updates Claude API resources from files in your repository, has seven flags:

- `--dry-run` prints the plan and exits.
- `--yes` applies without confirmation.
- `--force` applies despite changes made outside your files.
- `--prune` removes resources that no file declares anymore.
- `--upgrade` re-resolves skills referenced by GitHub URL.
- `--lock-file <path>` picks the lockfile, the record of which resources your files manage.
- `--verbose`, or `-v` for short, expands the plan.

The last one is purely about display. It adds unchanged resources and full field values to the printed plan, and it has no effect on what gets applied.